**Deleting or archiving a single secret in a Managed Agents vault**

Individual secrets have their own delete and archive calls in the Claude Managed Agents beta, apart from those of the vault (the Anthropic-managed store) that contains them. Deleting one means sending `DELETE /v1/vaults/{vault_id}/credentials/{credential_id}`, an operation called DeleteCredential. Archiving one is a different request, `POST /v1/vaults/{vault_id}/credentials/{credential_id}/archive`, which goes by the name ArchiveCredential. Vaults follow the same pattern, with DeleteVault and ArchiveVault as distinct operations.